Perpetuity growth is the preferred terminal value method in Task 3 (Valuation Analysis) of the initiating-coverage skill, in Anthropic's anthropics/financial-services repository:

```
Terminal Value = FCF(2029) × (1 + g) / (WACC - g)
```

FCF(2029) is the final-year unlevered free cash flow from the financial model, WACC is the weighted average cost of capital, and g is the perpetual growth rate. That rate is typically 2.0-3.0%, should not exceed long-term GDP growth, and is set at 2.5% in the base case.